**How Claude tracks progress while operating an interface**

To keep a task on course, Claude needs to know what the screen looks like after every click or piece of typed text. A screenshot provides that: it shows the new state of the environment and lets Claude measure its progress toward finishing the job. One arrives following every action, and this happens automatically. The behavior is built into computer use tools, which return the images because Claude would otherwise be unable to tell what its actions changed.